**Where does `budget_tokens` go in Managed Agents?**

*Porting a Messages API app to Managed Agents. Can't find where to put my thinking budget.*

There is no place for it. Extended thinking, the mode in which you choose a token budget for Claude's reasoning through `budget_tokens`, is not available in Managed Agents on Claude Platform. Setting that budget yourself is possible only on the Messages API, with a value such as this one:

```python
thinking={"type": "enabled", "budget_tokens": 10000}
```

That Python SDK argument has no counterpart for a managed agent. To influence how deeply the agent thinks, set effort on the agent's model. Effort replaces the developer-chosen token number as your control there.